# Worked example: reading a Claude response that cites two search results

Consider a Messages API request to `claude-opus-5-6` with two `search_result` blocks, the content type that lets Claude cite your own documents. A "Product Overview" result sits in the first user message. A "Pricing Plans" result arrives later in the conversation inside a `tool_result`. Each has one text block and citations enabled. Three of the text blocks in the reply are:

```json
[
  { "type": "text", "text": "Here's what I found about Acme Dashboard:\n\n**What it does:** " },
  { "type": "text", "text": "\n\n**Available plans:** " },
  {
    "type": "text",
    "text": "Acme Dashboard is available on the Starter plan at $10 per user per month and the Enterprise plan with custom pricing.",
    "citations": [
      {
        "type": "search_result_location",
        "cited_text": "Acme Dashboard is available on the Starter plan at $10 per user per month and the Enterprise plan with custom pricing.",
        "source": "https://docs.company.com/pricing",
        "title": "Pricing Plans",
        "search_result_index": 1,
        "start_block_index": 0,
        "end_block_index": 1
      }
    ]
  }
]
```

**Which blocks carry citations?** The answer is delivered as a series of `text` blocks. The two lead-in phrases are connecting text and have no `citations` field. The pricing statement relies on a search result, so it has a `citations` array that repeats the result's `source` and `title`.

**Why is `search_result_index` 1?** The counter runs over every `search_result` block in request order and ignores whether a block came from a user message or a tool. The overview appeared first and took index 0.

**What do 0 and 1 mean for the block indices?** The start is zero-based and the end is exclusive, so the pair selects the first text block only. Had the result held several blocks and the second been cited alone, the values would be `start_block_index: 1` and `end_block_index: 2`.

**Why is `cited_text` the entire result?** All of the pricing content was in one block, so any citation of it returns the full text.